An existing Model Context Protocol (MCP) group joining the formal Working Group and Interest Group structure was asked for little: recognize the proposal, recognize what was expected of the group, and accept a method by which it might eventually be retired. Certain groups were slated for retirement right away. The plan was to contact every group after approval and check that it agreed. SEP-1302 (created 2025-08-05, status Final) called this process "migration".